Claude Security is Anthropic's hosted product for vulnerability detection and patching, and the Claude Security plugin for Claude Code is its in-session version. The plugin does all of its work inside the Claude Code session that the user has open. It starts no separate process and runs no daemon, so scanning and fixing both happen within that one session.